**Timeline: Claude Security's path to public beta**

*Research preview.* Anthropic's vulnerability-scanning product first went by the name Claude Code Security. Hundreds of organizations of all sizes tested it in a limited research preview, scanning their codebases and generating targeted patches. Their feedback shaped the later release.

*The two months before the beta.* Anthropic refined the product based on its use in production across hundreds of enterprises and reported three lessons. Detection quality is paramount. Time from scan to fix is the metric that matters, and several teams went from scan to applied patch in a single sitting instead of spending days in back-and-forth between security and engineering. Teams also want ongoing coverage rather than one-off audits.

*Also before the beta.* Anthropic gave a number of partners access to Claude Mythos Preview as part of Project Glasswing, a step it described as recent when it announced the beta. The company says that model can match or surpass even elite human experts at both finding and exploiting software vulnerabilities.

*Public beta.* Under the name Claude Security, the product became available to all Claude Enterprise customers. It scans code and proposes fixes with Claude Opus 4.7, which Anthropic then called its most powerful generally available model, and it reaches a much wider set of organizations than Glasswing. The release added scheduled scans, scans targeted at a particular directory in a repository, dismissal of findings with documented reasons, CSV or Markdown export, and webhook delivery of results to Slack, Jira or other tools.

*Announced as next.* At launch, Anthropic said access for customers on Claude Team and Max was coming soon.